**Invalidating the GitHub token that `/web-setup` sent**

*I disconnected GitHub in my Claude connectors, so the token from `/web-setup` is dead now, correct?*

It isn't. Disconnecting removes it from your Claude account, but it stays valid on GitHub. To invalidate the token that the Claude Code `/web-setup` command sent, revoke it on GitHub. If you signed in to the GitHub CLI (`gh`) through the browser, the token belongs to the **GitHub CLI** entry under **Settings > Applications > Authorized OAuth Apps**.

Revoking that entry also signs the GitHub CLI out on your machines. Claude Code cloud sessions then lose GitHub access until you authenticate again in your shell:

```bash
gh auth login
```

and rerun `/web-setup` in the Claude Code CLI.